**Unattended runs of `daily-production-report` and pending normalizations**

The `daily-production-report` skill of the Claude for Manufacturing plugin can run unattended overnight, and such a run asks nothing. That matters when the plan and the output export spell a part number differently, because the skill normally asks a person for a yes on each unapproved normalization (a mapping from one spelling to the other). An unattended run cannot put that question. It carries the same provisional output-against-plan table and lists the normalizations as "proposed, awaiting approval."